**Transformer architecture**

The transformer architecture is an algorithmic breakthrough that helped make large language models (LLMs) like Claude possible. It was one contributor among several, since vast training datasets and powerful computing also belong to the technological journey behind LLMs. The video in Claude Academy's "Generative AI fundamentals" lesson gives the transformer architecture as its example of such a breakthrough.